**Fresh reasoning after tool results arrive**

Code that sends tool results to Claude Sonnet 5.5 should be ready for new reasoning in the reply. During a Claude Cookbook run with adaptive thinking and effort set to `"xhigh"`, Claude received London weather and news headlines, reasoned about them in a second `thinking` block, and then wrote its recommendation in a `text` block. Thinking that happens after tool output and between tool calls is called interleaved thinking, and Claude Sonnet 5.5 offers it without any beta header.